The Claude Support team helps with issues that come up while setting up single sign-on through OneLogin on Team plans, Enterprise plans, and Console organizations with a parent organization. A request should include two things: your OneLogin domain and a screenshot of your SAML configuration. Support does not provide the Audience (Entity ID), ACS URL, or SCIM credentials, which come from the WorkOS setup flow in the organization's settings.